Amara leads customer support at a company on Claude's Enterprise plan. She built a workspace full of troubleshooting guides and has been emailing the files around so that her thirty agents can rebuild it themselves.

On Team and Enterprise plans, a Claude project can be shared with other users in the same organization. Amara opens the project and clicks "Share project" to the right of its name. She can add people one at a time by name or email address, or paste a list of email addresses to share in bulk, which suits thirty agents. She selects a permission level for each member and clicks "Share" to send the invitations.

Two conditions block this. Sharing is unavailable if an admin has turned off project sharing, and the new version of projects (beta) can't be shared.